**`between_tools` and the fallback credit token**

`between_tools` is accepted as a `thinking` type by Claude Sonnet 5.5 alone:

```json
"thinking": {"type": "between_tools"}
```

Your own retry on a fallback model has two ways to deal with it: omit `thinking`, or set a type that the fallback model accepts. They differ for a fallback credit token. The token survives omission only, and even then just when the refused request sent the `server-side-fallback-2026-07-01` beta.